Someone who has just audited the Tamberwick Home support desk, the fictional router-and-six-subagents example in anthropics/single-agent-loop-kit, needs a way to check whether the audit landed where it should. The example was built with a known right answer for every subagent, so such a check is possible. Those answers are written down in `examples/support-desk/ANSWER-KEY.md`, which is meant to stay closed until the audit has been run.